To find retired Haiku model references in a codebase, search for these strings:

```text
claude-3-5-haiku-20241022
claude-3-5-haiku-latest
claude-3-haiku-20240307
claude-3-5-haiku@20241022
```

The first is the Claude Haiku 3.5 ID and the second is its alias. The third identifies Claude Haiku 3. The last is the Claude Haiku 3.5 ID on Claude Models on Google Cloud (Google managed). In a migration to Claude Haiku 5.5, every one of the four becomes `claude-haiku-5-5`. Code that runs on Amazon Bedrock should use the Claude Haiku 5.5 ID for that platform.